**I'm new to Zod. How can my MCP tool reject search text that's too short or too long, and say why in my own words?**

Chain `.min()` and `.max()` onto the string and pass a message as the second argument of each. Zod is the library used for runtime input validation in the Node/TypeScript guide of Anthropic's mcp-builder skill (anthropics/skills repository, v1 of `@modelcontextprotocol/sdk`). The guide's sample search tool defines its `query` field this way:

```typescript
query: z.string()
  .min(2, "Query must be at least 2 characters")
  .max(200, "Query must not exceed 200 characters")
  .describe("Search string to match against names/emails"),
```

The first argument is the length limit, so this field accepts 2 to 200 characters. The second argument is the custom error message for that limit.